**Planning memo: one Claude application, several hosting platforms**

**Context.** An application reaches Claude models through more than one platform, and the team wants to standardize on a single API version. Anthropic recommends the latest version whenever possible. Of the three Claude API versions (`2023-01-01`, the initial release; `2023-06-01`; and `2026-10-21`), the latest is `2026-10-21`.

**Where the latest version was made available.**

| Platform | Version `2026-10-21` |
|---|---|
| Claude API | Available |
| Claude Platform on AWS | Available |
| Claude Models on Google Cloud (Anthropic managed) | Available |
| Claude Models on Google Cloud (Google managed) | Available |
| Microsoft Foundry | Available |
| Amazon Bedrock, Claude 4.7 and later models | Available |
| Amazon Bedrock, earlier Claude models | Keep the API version in use today |

Claude Platform on AWS and Amazon Bedrock are separate rows. The model condition applies to Bedrock only.

**Consequence for configuration.** If any traffic goes to a Claude model earlier than 4.7 on Bedrock, a single global version setting won't cover the whole application. The version has to be chosen per route, with that Bedrock route left on its current version while the others move.

**Consequence for shared request code.** Version `2026-10-21` removed `temperature`, `top_p`, and `top_k` from the Messages API. On a route that uses this version, a request with any of the three returns a 400 error regardless of the model. A shared defaults object that injects `temperature` into every call would therefore break each upgraded route.

**Proposed order of work.** List each route by platform and model, take the three parameters out of the requests bound for upgraded routes, and then move the eligible routes to `2026-10-21`.